A security administrator doesn't want staff clicking "trust" on unknown servers in Claude Desktop. With the OpenSSH client, two steps stop the app from asking about host keys that aren't on record.

First, distribute the host keys in the client's system-wide `known_hosts` file, such as `/etc/ssh/ssh_known_hosts`, or distribute a host certificate authority. Second, set strict checking in the system-wide configuration file, such as `/etc/ssh/ssh_config`:

```
Host *
    StrictHostKeyChecking yes
```

Where this applies, `ssh` refuses any host whose key it can't verify. Three caveats matter. The file also governs other uses of the client, such as `git` over SSH. A user can override the setting. And `ssh` still accepts a key that the user adds to their own `known_hosts` file.